A code review bot was prototyped on the Claude API with Claude Mythos Preview, which reasoned at length about tricky changes and passed quickly over typo fixes. Now the company wants production traffic on Google Cloud or Microsoft Foundry, and the developer is checking whether the model choice carries over.

The bot relies on adaptive thinking, where Claude determines per request whether to think and how much. Claude Mythos Preview is listed for it on the Claude API. It does not appear in the adaptive thinking lists for Claude Models on Google Cloud (Google managed), Microsoft Foundry (hosted on Anthropic) or Microsoft Foundry (hosted on Azure).

Claude Mythos 5.2, 5.1 and 5 are listed through the Messages API on Google-managed Google Cloud and Anthropic-hosted Foundry. Azure-hosted Foundry lists no Mythos model, so there the developer would pick another, such as Claude Opus 5.5, keeping `thinking` set to `{"type": "adaptive"}`.